A support engineer fixes bugs whose details sit in the company's ticket tracker and internal docs, neither of which lives in the repository. She copies text back and forth and wishes Claude Code could reach those systems itself.

MCP servers provide that link. Anthropic describes them as how Claude Code connects to internal tools, data sources and APIs that it can't otherwise reach. According to Anthropic's May 2026 article on large codebases, the most sophisticated teams built MCP servers exposing structured search as a tool Claude can call directly. Others connect Claude to internal documentation, ticketing systems or analytics platforms, which matches what this engineer needs. The article also warns about sequence, listing "Building MCP connections before the basics are working" as a common confusion, and it puts CLAUDE.md context files first.